Compare two agents in Claude Managed Agents. One is asked to produce a single dataset, and the other fields requests all day in a chat surface. The second is interactive and handles a stream, so it starts conversationally, with no rubric attached to each reply. The first has exactly one result that can be checked, so the harness can grade it against a rubric and iterate. That rubric-driven start is an outcome, the default for any single deliverable, including a report, a PR or another artifact.